An on-call engineer at a ticketing company is paged about slow checkout. Claude Tag, working in the on-call channel, has already replied in the alert's thread: it points to a recent deploy, links the pull request, and proposes a rollback. He is tired and tempted to approve straight away.

One check comes first. Before approving a rollback that Claude Tag proposes for a latency alert, he should open the linked pull request and the latency dashboard and confirm that the deploy came before the latency rise. If the order holds, he approves in the thread, which is the signal Claude waits for before any rollback. If the slowdown started earlier than the deploy, he replies in the same thread to correct Claude's diagnosis.